**One Prompt Versus a Rule Engine: A Comparison**

The "Content policy enforcement with Claude" cookbook in Anthropic's claude-cookbooks repository contrasts two ways to check content against a written policy. The first places the entire policy document in a prompt, appends the content, and asks an LLM for a verdict. The cookbook calls this "a fine prototype" that works in a demo but says that at production volume it runs into all three constraints of policy review. The second approach, which the cookbook builds, has Claude extract typed fields from each submission and leaves the verdict to a rule engine of about 200 lines of plain Python that makes no model calls.

| Constraint | Single prompt, as the cookbook describes it | Cookbook pipeline |
|---|---|---|
| Consistency: identical submissions need the same answer | The same content can get different verdicts on different runs. | The engine gives the same verdict for the same inputs every time. |
| Explainability: submitters appeal and regulators ask | The explanation is generated prose that no reviewer can check line by line. | Each verdict carries a trace showing which rules fired and why. |
| Safe change: new state regulations and new kinds of scam alter the policy | A change is only a prompt edit, with nothing to review, diff or roll back, and nobody recorded which prompt version made past decisions. | Policy prose is compiled into a validated, versioned ruleset. |

Cost is concentrated in one step of the pipeline. The extractor, the stage that reads a submission's text and image into typed fields, makes one API call per submission, and the cookbook states that this call is the entire per-review cost.